A travel agency's operations engineer is writing a recovery plan for an itinerary agent that runs on Kubernetes. The plan backs up PostgreSQL nightly and assumes that the backup alone could bring everything back if the cluster were lost.

For self-hosted Claude Managed Agents, the backup isn't enough. The server encrypts the credentials that it stores with `CMA_STORE__CREDENTIALS_ENCRYPTION_KEY`, held in the Secret `cma-server-keys`, and a restored database needs that key. During the install, she generates it into the shell variable `ENCRYPTION_KEY`, prints it, and keeps a copy outside the cluster:

```bash
echo "$ENCRYPTION_KEY"
```

The temporary file `secrets.env` gets the opposite treatment. It holds the database password and the Claude API key, and `chmod 600` protects it while it exists. Once the Secrets are created, she deletes it. The database password remains available in the `cma-server-db` Secret.